Example code for calling the Claude API with the Anthropic C# SDK can use .NET namespaces that it never imports explicitly. A developer whose `.csproj` does not contain `<ImplicitUsings>enable</ImplicitUsings>` adds whichever of these lines the program needs:

```csharp
using System.Linq;
using System.Collections.Generic;
using System.Threading.Tasks;
using System.IO;
```

The examples omit them because they rely on the `ImplicitUsings` setting, which `dotnet new console` switches on when it creates the project.